`TRIGGER_THRESHOLD`, `TOTAL_TOKEN_BUDGET` and `n_compactions` are the application variables in this Python token-budget request for threshold compaction, the beta Claude Messages API feature that summarizes older context. The threshold feeds the `trigger`, and the same `compact_20260112` edit sets `pause_after_compaction` so the client can update its counter, which begins at 0.

```python
TRIGGER_THRESHOLD = 100_000
TOTAL_TOKEN_BUDGET = 3_000_000
n_compactions = 0

response = client.beta.messages.create(
    betas=["compact-2026-01-12"],
    model="claude-opus-5-6",
    max_tokens=16000,
    messages=messages,
    context_management={
        "edits": [
            {
                "type": "compact_20260112",
                "trigger": {"type": "input_tokens", "value": TRIGGER_THRESHOLD},
                "pause_after_compaction": True,
            }
        ]
    },
)
```